# Team memo: choosing a cloud home for our Managed Agents workload

**To:** platform engineers
**Subject:** Claude Platform on AWS or Claude Models on Google Cloud (Anthropic managed)

Our research agent will run on Managed Agents, and its steps range from trivial lookups to long analysis. That mix suits adaptive thinking, in which Claude determines for each request whether to reason and for how long. Nobody needs to enable it: inside Managed Agents it is always on.

Both candidates offer adaptive thinking through Managed Agents and through the Messages API, so the choice turns on models.

**Supported on both platforms**

- Claude Fable 5.2, 5.1 and 5
- Claude Opus 5.6, 5.5, 5, 4.8, 4.7 and 4.6
- Claude Sonnet 5.6, 5.5, 5 and 4.6
- Claude Haiku 5.5

**Supported only on the Google Cloud option**

- Claude Mythos 5.2, 5.1 and 5

Claude Platform on AWS lists no Claude Mythos model for adaptive thinking. Claude Mythos Preview is on neither list.

**Recommendation.** If we stay with Claude Opus 5.6 or Claude Sonnet 5.6, either platform covers us. If we plan to try Claude Mythos 5.2, the Anthropic-managed Google Cloud offering is the only one of these two that works. Do not confuse it with the Google-managed variant, which lists adaptive thinking for the Messages API alone.

**Data handling, for reference.** Adaptive thinking is available on select models and is eligible for both HIPAA readiness and zero data retention. The retention eligibility carries a caveat, because Covered Models are subject to restrictions. These statuses name `/v1/messages` as the applicable endpoint.